**Does the Dockerfile need different base packages per cloud?**

*I build one image per deployment target for our Python service. Which part of the Anthropic install actually changes between clouds?*

Only the pip extra changes. The base `anthropic` package already contains all six cloud platform client classes of the Anthropic Python SDK: `AnthropicVertex`, `AnthropicGoogleCloud`, `AnthropicBedrockMantle`, `AnthropicBedrock`, `AnthropicAWS` and `AnthropicFoundry`. An extra is the bracketed name in a pip install, and it pulls in the additional dependencies a given client needs:

```bash
pip install "anthropic[vertex]"        # AnthropicVertex
pip install "anthropic[google_cloud]"  # AnthropicGoogleCloud (beta)
pip install "anthropic[bedrock]"       # AnthropicBedrockMantle, AnthropicBedrock
pip install "anthropic[aws]"           # AnthropicAWS (beta)
```

`AnthropicFoundry`, the Microsoft Foundry client, has no extra, so that image can run plain `pip install anthropic`.